**Running npm tools in a Deno shop**

Lukas works at a startup that standardized on Deno. He wants an agent to scaffold apps and run a linter, but his first draft of the lint command granted no file access and mixed Deno's options with the linter's.

An Agent Skill can put `deno run` one-off commands in its `SKILL.md` instructions. `deno run` ships with Deno and runs scripts directly from URLs or specifiers such as `npm:eslint@9`:

```bash
deno run npm:create-vite@6 my-app
deno run --allow-read npm:eslint@9 -- --fix .
```

Two rules fix his draft. Filesystem or network access requires permission flags, and `--allow-read` is one of them. The `--` separator divides Deno's flags from the flags that belong to the tool, which is why `--fix .` comes after it in the second command.